**I asked a session to push a release tag and clean up an old remote branch, and both pushes failed. We let Anthropic handle git on our runner. What's going on?**

Those failures are expected. The Anthropic git proxy, the option in which Anthropic serves git for sessions on a Claude Code self-hosted runner, allows branch pushes only. A push that deletes a branch fails, and so does a push to any other kind of ref, such as a tag. Your tag push hit the second restriction, and the branch cleanup hit the first.

This limit is one of the trade-offs for keeping session git credentials out of the runner image. Self-hosted environments are in public beta on Team and Enterprise plans.